Did the scheduled trigger produce a session, and if not, why? The deployment run record that Claude Managed Agents (beta) writes for each attempt answers both. A rejected attempt is labeled with a reason such as `session_rate_limited_error`, `environment_archived_error` or `agent_archived_error`, found in the `type` of its `error`. An attempt that worked links to its active session through `session_id`, which C# and Go spell `SessionID`, PHP `sessionID` and Java `sessionId`.